**Q: I'm new to TikTok ads and only have a few lines describing what I want to promote. Can a Claude plugin turn that into a whole campaign plan?**

The `tiktok-campaign-build` skill in the TikTok Ads Skills by PaidSync.ai plugin is meant for that job: it takes a short brief and plans a complete TikTok campaign from it. The plan sets out the objective, the optimisation event, and the budget and bid. It lays out ad groups, each with locations, audiences and placements. At the ad level, the plan includes ads whose ad text is counted to the limit.